An insurance quoting portal written in Java has a planning ticket titled "move to the newer Claude API version", and the engineer assigned to it has spent an hour hunting through config files for the date string to edit.

With the Anthropic Java SDK, the change happens in the dependency. Each request to the Claude API is made under some API version, and the SDK uses whichever one was current at the time its major version was released. The major version is the first number in `com.anthropic:anthropic-java:3.27.0`. Bumping from one 3.x release to another 3.x release therefore keeps the same API version, and reaching a newer API version means upgrading to a new major release of the SDK.

The engineer rewrites the ticket as a major upgrade of `anthropic-java` and follows Anthropic's migration guide, "Migrating to API version 2026-10-21", which covers the move to the version introduced with 3.0.0.